# Code review: a cart widget built with `@modelcontextprotocol/ext-apps`

This TypeScript MCP App widget uses supersession, meaning that older copies of the widget in a Claude conversation stand down once a newer copy exists. The boolean `superseded` records that state, and `announce()` broadcasts the widget's server-minted key to its siblings. The submitted draft follows.

```ts
await app.connect();
app.addEventListener("toolresult", (params) => {
  orderKey = params.structuredContent.createdAt;
  announce();
});

addButton.onclick = () => {
  items.push(pickRandomItem());
  app.updateModelContext({ content: [{ type: "text", text: items.join(", ") }] });
};
```

**Listener placement.** The pattern registers the `toolresult` listener first and awaits `app.connect()` afterward. Please swap the two.

**Typing.** `structuredContent` comes through as `Record<string, unknown>`. Define `type CartResult = { items?: string[]; createdAt?: number; seq?: number }` and write `const sc = params.structuredContent as CartResult | undefined`.

**Key validation.** Proceed only if `sc` exists and `Number.isFinite(sc.createdAt)` holds. Inside that branch, assign `orderKey`, assign `seq` when `sc.seq` is finite, set `keyFinalized = true`, and then call `announce()`.

**Missing guards.** The election achieves nothing if a superseded copy keeps talking to Claude. Each call to `app.updateModelContext` or `app.sendMessage` needs an early return, and the click handler should carry the same check.

**Visible state.** The render function should disable the buttons on an old copy and display a banner directing the user to the newest instance.

```ts
function updateModelContext() {
  if (superseded) return;
  app.updateModelContext({
    content: [{ type: "text", text: `Cart has ${items.length} item(s): ${items.join(", ")}.` }],
  });
}

addButton.onclick = () => {
  if (superseded) return;
  items.push(pickRandomItem());
  render();
  updateModelContext();
};

function render() {
  card.classList.toggle("superseded", superseded);
  badge.textContent = superseded ? "Superseded" : "Live";
  addButton.disabled = superseded;
}
```

Here `addButton`, `card` and `badge` are DOM elements in the widget, and `pickRandomItem` is the author's helper that returns a string.